**What an `slch_` identifier is for**

A string that begins with `slch_` identifies a Slack channel set up for Claude Tag in the Claude API. To fetch that channel and its settings, a caller puts the string at the end of `/v1/organizations/claude_tag/slack_channels/` and sends a GET request. The slot that receives it is the `id` path parameter of the beta Get Slack Channel endpoint.